Fourteen days is the lookback window used to collect evidence before a HubSpot deal is cleaned up in one of Anthropic's worked examples. Emails with the deal's contacts and calendar events from those two weeks are pulled alongside the deal record. Each person who appears in that activity is checked for presence on the deal and in HubSpot, and resolving the deal is unnecessary when the user has already named it. These are the context and resolve steps of crm-autopilot, a skill in the Small Business plugin.